The console of a Zoom meeting bot on Windows scrolls too fast for its operator to read, since it prints a line for every picture, and nothing tells her when the feed switches on or off.

The Windows Meeting SDK raw video capture example in the Zoom plugin from Anthropic's knowledge-work-plugins repository addresses both. Its frame callback, `onRawDataFrameReceived`, returns early on a null frame and logs only every 30 frames, about once a second at 30fps. Its status callback, `onRawDataStatusChanged`, handles the `RawDataStatus` values `RawData_On` and `RawData_Off` and prints any other value in a default branch.

```cpp
// in onRawDataFrameReceived(YUVRawDataI420* data)
if (!data) return;
if (frameCount % 30 == 0) {
    std::cout << "[VIDEO] Frame " << frameCount << std::endl;
}
frameCount++;

// in onRawDataStatusChanged(RawDataStatus status)
switch (status) {
    case RawData_On:
        std::cout << "[VIDEO] Raw data ON" << std::endl;
        break;
    case RawData_Off:
        std::cout << "[VIDEO] Raw data OFF" << std::endl;
        break;
    default:
        std::cout << "[VIDEO] Status: " << status << std::endl;
        break;
}
```